**We're moving from the direct Claude API to Microsoft Foundry next quarter. Are refusal responses still a preview feature over there?**

No, refusal responses are stable on Microsoft Foundry, just as they are on the Claude API. A refusal response is a 200 response whose `stop_reason` is `"refusal"`, returned when a safety classifier declines a request. Seven platforms offer it with stable status:

- Claude API
- Microsoft Foundry
- Claude Platform on AWS
- Amazon Bedrock
- Amazon Bedrock (bedrock-runtime)
- Claude Models on Google Cloud (Anthropic managed)
- Claude Models on Google Cloud (Google managed)

Keep your `stop_reason` check in place after the move, since the 200 status won't reveal the refusal.